Late in the day, a clinical research fellow reaches the last step of her protocol draft and the merge does not go through. She needs to know what to look at first.

The clinical-trial-protocol skill in the anthropics/healthcare GitHub repository covers this case in Step 5, its concatenation step. If concatenation fails, the instructions tell Claude to show this message:

```
Error: Unable to concatenate protocol sections.

Please check that all section files exist and are readable:
  - waypoints/02_protocol_foundation.md
  - waypoints/03_protocol_intervention.md
  - waypoints/04_protocol_operations.md

Error details: [error message]
```

These three files are the inputs to the merge, so the message asks her to confirm that each exists and can be read. The final line carries the error details, in place of the `[error message]` placeholder.